**`app.downloadFile` call for a CSV file (TypeScript)**

`app.downloadFile` takes a request with a `contents` array and an options argument, and resolves to a result with `isError`. This call saves a CSV file from an MCP App running in Claude, using `@modelcontextprotocol/ext-apps` 1.1.2 or later:

```ts
import { App } from "@modelcontextprotocol/ext-apps";

const app = new App({ name: "Shopping list", version: "1.0.0" });
await app.connect();

const { isError } = await app.downloadFile(
  {
    contents: [
      {
        type: "resource",
        resource: {
          uri: "file:///shopping-list.csv",
          mimeType: "text/csv",
          text: "item,quantity\nmilk,2\n"
        }
      }
    ]
  },
  { timeout: 600_000 }
);
```

The `uri` names the saved file, `text` holds the data, and `timeout` is in milliseconds. In a real view, the call belongs in a click handler, after a check of `app.getHostCapabilities()?.downloadFile`.